Custom rate limits and hands-on help with the Claude API are arranged by contacting Anthropic's sales team. The same contact can bring billing via monthly invoices, onboarding supported by Anthropic, and support for both prompting and deployment. On Anthropic's enterprise solutions page, these services for Claude Platform customers are grouped under the heading "Get extra support".